When a TRES manual transaction or sub-transaction upload CSV fails with "Missing required column(s): ...", the header row needs checking. Fixing that row, validating it, or building it in the first place is the job of `tres-upload-tx-header-validation`, a skill in the TRES Finance plugin for Claude Code. Row values and the upload workflow fall outside it, since the skill deals only with how the headers are named.